**Am I right that scripted Claude Code runs no longer rewrite `~/.claude.json` each time they run?**

You are, provided nothing in the file changed. Claude Code 2.1.318 improved unattended runs so that they stop rewriting `~/.claude.json` on every run when its contents would stay the same. The changelog gives two kinds of unattended run: `claude -p` and SDK apps. Before that release, such runs rewrote the file each time, changed or not. The improvement concerns only the case where nothing in `~/.claude.json` changed, so it is not a promise that unattended runs never write to the file.